Completing a transaction and maintaining compliance both require actions in several systems, so information alone does not finish a financial workflow. AI agents can bridge the gaps between those systems, according to Anthropic. Its October 30, 2025 article "Building AI agents for financial services" calls the issue that agents tackle here the "process completion problem".